The Upwork plugin for Claude includes a dashboard tool for each of three account types (client, freelancer and agency) along with two financial tools, one named for clients and one named for freelancers:

```
upwork__get_client_dashboard
upwork__get_freelancer_dashboard
upwork__get_agency_dashboard
upwork__get_client_financials
upwork__get_freelancer_financials
```

All five names appear under Tools on the plugin's Claude marketplace listing.